**The 4-breakpoint limit in Claude prompt caching**

Cache breakpoints, set with `cache_control`, are limited to 4 per prompt on the Claude API. More than one is needed only in three cases:

- A growing conversation pushes the breakpoint 20 or more blocks past the last cache write, which leaves the prior entry outside the lookback window.
- Sections update at different frequencies and should be cached independently.
- Cost optimization calls for explicit control over what gets cached.